**Git traffic that the app makes for local Code sessions**

A release engineer at a game studio notices repository fetches and pushes that Claude Desktop on 3P performs on its own for his local Code sessions, and he wants them on the company proxy.

In Claude Desktop 20.24353.0 or later, Git fetches and pushes over HTTP or HTTPS that the app itself makes for local Code sessions use the pinned key, if one is set. The pinned key is `egressProxyUrl` or `egressProxyPacUrl` in managed configuration. On Windows, his administrator adds a `REG_SZ` value named `egressProxyUrl` under `HKLM\SOFTWARE\Policies\Claude`, and he quits and reopens the app, which reads the keys once at launch.

One thing can override it: Claude Code managed settings take precedence over the pinned key for this Git traffic. If the pushes still take another route, he checks the app version and whether those settings are deployed.